**Decision guide: validation and runtime checks in anthropic-sdk-go**

These questions apply the `REVIEW.md` of the Anthropic SDK for Go (anthropics/anthropic-sdk-go) to a pull request that involves checking values. "Important" is the file's label for issues to report alongside functional bugs.

**1. Does the code copy validation that the API does?** A client-side copy is Important.

**2. Does it validate, reorder, default or drop part of a request the caller built?** That is Important.

**3. Does it fail on an enum member, union variant or field that this SDK version does not know?** That is also Important.

**4. Does it add a runtime check of an API response (a model's tool input counts), or a runtime type check of input the caller's types cover?** If the code could go on without the check, report it. A clearer error for a value that would fail anyway is not a reason, and neither is being more idiomatic or more robust. Four cases fall outside the rule:

- a null check on an optional value
- a value that decides a security or permission question
- a tool runner parsing a model's tool input into the tool's declared type
- reading into an error body that may not be an object, where that read would otherwise throw; the fields it reads still pass through as-is

**5. Is a check missing?** Do not report a missing response check, a missing runtime type check of input the caller's types cover, or missing client-side validation, and do not suggest one as an idiom or for robustness. The two exceptions are the security or permission value and the error-body read described above.

**6. Is the concern something an application can do to its own process, credentials or telemetry?** Leave it unreported.